A woman who runs a small online bookshop already looks up visitor addresses through ipgeolocation.io, a service that returns information about IP addresses, the numeric labels that identify devices on the internet. She would like to ask for those lookups inside her conversations with Claude, and she wants a connector made by the company itself instead of one built by a stranger.

The IPGeolocation.io MCP Server fits both wishes. An MCP server is a connector that exposes a set of tools to Claude, and this one is the official MCP server from ipgeolocation.io. It is listed as a plugin in the Claude marketplace on claude.com, at `claude.com/marketplace/plugins/ipgeolocation-io-mcp-server`. To set it up, she opens that listing and selects "Add to Claude", which opens in a new tab.